**Before pasting results into a ticket**

Check which tool produced the text. Lines that quote a changed system prompt, tool description or message reveal captured conversation content, so they stay private; these are the attribution lines of `prefix_diff.py`. A report free of message content can circulate after a search confirms that no fragment of your API key or token is in it; that is the `--json` output of `drop_block_probe.py`. Both scripts investigate preserved-thinking breaks on the Claude API, where models like Claude Fable 5.1 lose reasoning after history edits.